**New admin here. One repository in our Claude Code Review table says "Custom". What does that label mean?**

It means the repository has been set differently from its GitHub organization. When an admin covers a whole GitHub organization, by setting **Review runs** on the organization's row in the **Repositories** table under **Organization settings > Claude Ship** on claude.ai, the repositories in it take that option. If someone later changes one of them, say to Manual while the organization is on After every push, the table marks it **Custom**. Keep in mind that the next time the organization's row is set, its repositories take the newly selected option, except those turned off on their own rows.